On Google Cloud (Anthropic managed), the Claude API's beta List Sessions endpoint, which returns Managed Agents sessions in response to a GET request, is reached at this URL:

```
https://claude.googleapis.com/v1/projects/$ANTHROPIC_GOOGLE_CLOUD_PROJECT/locations/global/workspaces/$ANTHROPIC_GOOGLE_CLOUD_WORKSPACE_ID/invoke/v1/sessions
```

The host is `claude.googleapis.com`. The path names the project, then the location `global`, then the workspace, and finishes with `invoke` followed by the endpoint's own path, `/v1/sessions`.